The `messages/count_tokens` endpoint of the Claude API, which counts input tokens before a message is sent, restricts how images and PDFs are supplied. An `image` or `document` block whose source is `url` or `file` produces an `invalid_request_error`, even though the Messages API accepts such blocks. To be counted, an image or PDF has to be sent as base64 data.